Moving from SPIRE to another SPIFFE product changes where you look for two setup tasks in Claude API federation: exposing the OIDC discovery endpoint and fetching JWT-SVIDs, the workloads' signed identity tokens. For those, follow the vendor's documentation. Also make sure its tokens carry `iss` and `iat`, which Anthropic requires; `sub` and `aud` already match across implementations. After that, Anthropic configuration, token acquisition and use, and rule scoping in Workload Identity Federation proceed as they would with SPIRE.